notion-knowledge-capture is one of the skills included in Notion Memory, a plugin in the Claude marketplace. According to the plugin's listing, it transforms conversations and discussions into structured documentation pages in Notion. The skill captures insights, decisions and knowledge from the chat context, formats that material appropriately, and saves it to places such as wikis.